Because a Claude Managed Agents (beta) agent composes each dynamic workflow from the contents of its prompt, a developer changes a run's behavior by changing the prompt's words. An invoice-auditing agent might need every invoice reviewed twice and failed items reported as not covered. A research agent might need today's date given to each worker and a cap on how long the run lasts. Those needs map to the four kinds of lines worth adding to the `system` prompt when a job requires them: second-look review, failed-agent handling, date and time, and time limit.